The `forecasting` skill is part of the StockPilot workshop (Code with Claude 2026, Workshop W5), kept in the anthropics/cwc-workshops repository under `agent-decomposition`. It tells an inventory-management agent how to produce a demand forecast for a SKU (an individual stocked product) and when to hand that work to a subagent instead of computing it directly. Its frontmatter states when to load it:

```yaml
name: forecasting
description: How to produce a demand forecast for a SKU, and when to delegate that to a subagent vs. compute it yourself. Load this for any task involving "forecast", "how much will we sell", "next month", promos, or seasonal SKUs.
```